# Acceptance criteria for an organization-wide Claude Tag audit job

The job checks Claude's Slack configuration against company policy through the Claude Tag API (beta, Claude Enterprise only). It is accepted when each statement below holds.

**Sequence**

- Workspaces are listed first, then the channels of each workspace.
- When a Slack Enterprise Grid is connected, the channels stored under the Grid's ID are listed next.
- Bundles (named sets of access such as connectors and repositories) are then listed, along with each Bundle's targets.
- Matching, the claude.ai check and flagging follow, in that order.

**Requests**

- List Slack Workspaces and List Slack Channels both send `include_inherited` as `true`. A Java or PHP build uses `includeInherited`, and a C# or Go build uses `IncludeInherited`.
- No list stops at its first page.

**Matching**

- Given a `slack_channel` target, the Bundle is recorded on the channel with that `slch_` ID.
- Given a `slack_workspace` target, the Bundle is recorded on the workspace with that `slws_` ID and on that workspace's channels.
- A test with only a workspace target must still show the Bundle on those channels.

**Completeness**

- The report is marked unfinished until a person has checked claude.ai. The API's lists omit some access, such as Bundles that Claude Tag manages, and some channels, such as those that are not set up.

**Findings**

- A channel with a guest policy of `allow` is flagged.
- A channel missing from the approved list is flagged when Claude is on there.